Signing in to an SMTP server from self-hosted Claude Managed Agents takes a name and a password together. Supplying just one of them leaves the server unable to send email, while an SMTP server that needs no sign-in is configured with neither. The password is `mail.password`. The sign-in name, for example `mailer`, has no default and goes in `mail.username` (`CMA_MAIL__USERNAME`).